**The order of basic checks after upgrading the Zoom React Native wrapper**

An upgrade of the Zoom Meeting SDK React Native wrapper calls for another pass through four stages of basic testing. The run begins with init, moves to isInitialized, continues with join/start and ends with cleanup. Written out, the order is:

```
init -> isInitialized -> join/start -> cleanup
```

Re-running these smoke tests is the fourth item on the upgrade checklist in the version drift guidance of the Zoom plugin, the partner-built Claude plugin found in Anthropic's knowledge-work-plugins GitHub repository.